# Worked example: sandbox binaries for Claude Code on an air-gapped Linux host

An administrator runs Claude Code on an air-gapped Linux machine. Vendored copies of bubblewrap and `socat` sit in `/opt/admin`, which is not on `PATH`, and the platform needs a differently built ripgrep, installed at `/usr/local/bin/rg`. All three locations go into managed settings:

```json
{
  "sandbox": {
    "enabled": true,
    "bwrapPath": "/opt/admin/bwrap",
    "socatPath": "/opt/admin/socat",
    "ripgrep": {
      "command": "/usr/local/bin/rg"
    }
  }
}
```

**`sandbox.bwrapPath`.** Claude Code uses this bubblewrap binary at two moments: during the dependency check at startup, and each time it wraps a sandboxed command. Without the key, it searches `PATH` for `bwrap`.

**`sandbox.socatPath`.** The sandbox network proxy uses this `socat` binary. Without the key, Claude Code searches `PATH` for `socat`.

These two keys share the same rules. They work on Linux and WSL2 only, they belong only in managed settings, and their value must be an absolute path. Had the administrator written a relative path, Claude Code would drop it and fall back to a `PATH` lookup, which on this host would miss the vendored copies.

**`sandbox.ripgrep`.** This key is an object instead of a string. `command` holds the path of the binary, and an optional `args` array lists arguments to prepend. Its scope is wider, so a developer could also set it in user settings at `~/.claude/settings.json`. If nobody sets it, the sandbox shares the ripgrep binary that Claude Code itself uses. That is the bundled one, unless the `USE_BUILTIN_RIPGREP` variable is set to `0`.